Cue is RSVPify's in-app assistant. RSVPify's Claude marketplace listing states that "Every action RSVPify's in-app Cue assistant can take is available here", meaning through the RSVPify connector for Claude. The listing draws a conclusion from that parity: because the connector exposes the same actions as Cue, Claude can drive an organizer's event program end-to-end.